Administrators in Claude for Government choose which models a seat tier allows in Claude Desktop, but one property of those models is outside their control. Anthropic decides model by model whether Claude can hold about one million tokens (short pieces of text) in view, and the admin portal does not set it. This property is the 1M context window.